**The tunnel detail page: Domain and Token**

The tunnel detail page in the Claude Console supplies both values that a manual Docker Compose install of MCP tunnels on Claude Platform (research preview) starts from. **Domain** has the form `abcd1234.tunnel.anthropic.com` and can be copied directly. **Token** has to be fetched first: click the eye icon next to it, then use the copy icon. Store both in your shell for the remaining steps.

```bash
export TUNNEL_DOMAIN=YOUR_TUNNEL_DOMAIN_HERE
export TUNNEL_TOKEN='eyJ...'
```